On Monday morning a DevOps engineer asks for the team's status page to be refreshed and wants a short account of what moved since Friday.

The project-artifact skill in anthropics/claude-plugins-official makes this possible with a JSON state block called `artifact-state`. For a project driven by pull requests, its `workstreams` array holds one entry per PR, with this set of keys:

```
{"repo", "number", "workstream", "draft", "ci", "unresolved", "state"}
```

These fields are enough for the next refresh in Claude Code to report merged PRs, new PRs, CI flips and movement in review threads without re-reading the old prose. The skill says to keep these exact keys so that successive renders diff cleanly. The engineer's Monday summary comes from comparing live PR state with the entries saved earlier.